A beta value that your organization is not enabled for looks exactly like a nonexistent one when the Claude API rejects it. Either way the status is 400, the type is `invalid_request_error`, and the message reads ``Unexpected value(s) `<value>` for the `anthropic-beta` header.`` On seeing that text, consider both possibilities for what was sent in `anthropic-beta`: the value may not exist, or it may be real and not enabled for you.